**Which Claude Code version brought the desktop command to Arm PCs**

Windows users on Arm computers got Claude Code's desktop command on December 1, 2026, with version 2.1.334. Running `claude --version` shows which version is installed. Linux desktops received the same pair in the following release, 2.1.335, on December 3, 2026. The two ways to invoke it are `/desktop` and `claude --desktop`.

```
claude --version
claude --desktop
```